**Finding which users consume the most tokens**

An administrator of a Claude Enterprise organization who wants a ranked list of token consumption by person, over a span of dates, can get it from a legacy Claude API report. The request needs two things: the organization has to be on a Claude Enterprise plan, and the API key has to have the `read:analytics` scope. The response lists usage per user, ordered by whichever token metric was chosen. This operation is named Get Per-User Token Usage, and its path is `GET /v1/organizations/analytics/user_usage_report`.